**Q: In a bank rec, you subtract outstanding checks from the ledger side, correct?**

Not in the standard format given by the reconciliation skill in Anthropic's finance plugin. There, outstanding checks come off the bank side. The general ledger (GL) side is adjusted for unrecorded interest or credits, unrecorded bank fees and GL errors. The two adjusted balances should differ by $0.00:

```
Balance per bank statement:         $XX,XXX
Add: Deposits in transit            $X,XXX
Less: Outstanding checks           ($X,XXX)
Add/Less: Bank errors               $X,XXX
Adjusted bank balance:              $XX,XXX

Balance per general ledger:         $XX,XXX
Add: Interest/credits not recorded  $X,XXX
Less: Bank fees not recorded       ($X,XXX)
Add/Less: GL errors                 $X,XXX
Adjusted GL balance:                $XX,XXX

Difference:                         $0.00
```